An operations manager at a wealth firm is asked where the numbers in an automated portfolio check would come from and what the check would produce. In Anthropic's Claude for Financial Advisors plugin, the portfolio-rebalance-review skill takes performance from the connected portfolio platform, which can be Orion Connect, Addepar or Envestnet/Tamarac, and takes holdings and tax lots from the custodian, Schwab. With that data it analyzes allocation drift, meaning how far the portfolio has moved from its targets, against the IPS (investment policy statement) or a model portfolio. It then maps the client to a model portfolio, prepares a rebalance with tax-aware rebalance opportunities to consider, and writes a rebalance rationale memo for the compliance file. The advisor still exercises judgment and makes the recommendation.